**Starting dictation in Claude for M365**

Dictation in Claude for M365 begins with a click on the microphone icon, which sits on the right side of the chat input. Two visual changes follow: the placeholder text switches to "Listening..." and the button highlights. The user can then speak the prompt instead of typing it. The feature is available in desktop Excel, PowerPoint, Word, and Outlook for organizations that use direct Claude authentication.